**Comparison: three kinds of checking that involve Claude at Capitec**

Anthropic's customer story on Capitec, a South African bank with over 26 million clients, describes Claude at work in three kinds of checking: code review, testing and audit. They differ in what Claude does, in what prompted the change and in the result that is reported.

| Kind of check | What Claude does | Reported result |
|---|---|---|
| Code review | Screens every code commit before a human reviews it | At least half of commits are sent back |
| Testing | Takes part in agentic testing | Faults found that no human tester would have tried |
| Audit | Lets auditors query the log systems | Auditors do not wait for an engineer to find the file |

Code review changed because of volume. The number of commits (recorded code changes) and pull requests (changes submitted for review) grew roughly tenfold, so the bank placed Claude ahead of the human reviewer. A commit that falls short of Capitec's standards goes back before a senior engineer sees it, and that happens to half of commits or more.

Testing is described as an area of current spending. Capitec is investing heavily in agentic testing, in which an AI agent does the testing, and the story says that Claude has already turned up faults that no human tester would have tried.

Audit differs from the other two because the change is in who retrieves the information. An auditor who needed something from Capitec's logs used to depend on an engineer to locate the file. Auditors now put their queries to the log systems themselves, through Claude.